**Which code does a Claude Code cloud scheduled task work on, and how do I recognize its branches?**

It works in the GitHub repositories you select, one or several, in the **Repository** row of the **New scheduled task** dialog. That row sits below **Trigger**; if it isn't there, expand **Advanced settings** and look on the **General** tab. At the start of a run, each selected repository is cloned. Claude puts its changes on branches that it creates with the prefix `claude/`, which makes them easy to spot. Cloud scheduled tasks, once known as routines, are a research preview feature of Claude Code.